Spending was never shown in the results table for a furniture retailer's assembly-help bot, because quality was all anyone cared about when the Claude eval was built. Now finance wants each conversation to be cheaper, and the developer starts an optimization loop.

The `/claude-api hillclimb` workflow, which edits a Claude app and reruns a fixed eval in rounds, keeps its settings in `_state.json`. That file has a `perf_fields` entry naming the performance fields. When the goal is cost, `cost_usd` has to be listed there; when the goal is latency, `latency_s` has to be.

The earlier choice of display columns at eval-building time doesn't matter, since the goal forces the column. For this bot, `cost_usd` goes into `perf_fields` before the loop begins, and the headline quality metric is held within noise of baseline.